**Q: If schema violations are so rare on Claude, I can turn on eager_input_streaming and skip error handling, right?**

Not quite. Anthropic's commerce agents guide of September 2, 2026 reported that in its evals, schema violations in presentation tool calls (tool calls that display UI components) were very rare on Claude Sonnet-class models and up. Very rare still leaves some cases.

Setting `eager_input_streaming: true` on a tool definition gives a token-level stream by skipping server-side buffering, and that removes the server-side schema guarantee. For this reason the guide still advises wrapping the call in a retry, so that the occasional violation that slips through gets handled.